The setup file for a Google Cloud customer-owned bucket in Enterprise Frontier Safeguards (EFS, in beta) needs two kinds of care while you retire the bucket. First, it must stop being applied: any `terraform apply` recreates Anthropic's grants, so halt every pipeline that runs it. Second, it must not be thrown away. Keep it together with its state, because Terraform without the file plans to destroy all that remains in the state, and `prevent_destroy` no longer blocks that.